Every service in a developer's benefits system has had its own code review, and each review turned up only small issues. Her manager asks whether that means the whole system is sound.

It may not be. In its November 30, 2026 announcement of Claude Mythos 5.2 in AWS GovCloud (US), Anthropic explains that serious vulnerabilities can remain hidden when code is checked one service at a time. These include vulnerabilities that stem from how systems connect and work together.

The small issues deserve a second look as well. Several weaknesses that look minor on their own can be linked into an exploit chain, which allows attackers to access sensitive information, gain control of systems, or disrupt key services. She can tell her manager that service-by-service reviews may miss flaws of this kind.